A script that only measures prompt size on Claude Platform on AWS calls `POST /v1/messages/count_tokens` and never `POST /v1/messages`. AWS IAM can grant exactly that, because the two routes require separate actions in the `aws-external-anthropic` namespace. The counting route needs `CountTokens`, and the route that runs inference needs `CreateInference`. If the script later starts sending messages, its policy must gain the second action. Calls to either route appear in CloudTrail under the Data event type.